`/claude-api` can either carry out a migration to Claude Fable 5.2 or only report on one. This form has Claude migrate an existing project:

```text
/claude-api migrate this project to claude-fable-5-2
```

This form asks Claude to list what would break and tells it to leave the code alone:

```text
/claude-api list what breaks moving to claude-fable-5-2. Don't edit code.
```

In both, `claude-fable-5-2` is the model name of Claude Fable 5.2.